`memory_stores`, `memoryStores` and `MemoryStores` are the Python, TypeScript and Go spellings of one SDK namespace, the one for memory stores in Claude Managed Agents (public beta). A memory store holds text documents that persist across sessions. The creation method also varies: Python and TypeScript call it `create`, while Go calls it `New` and takes `ctx` first.

```text
Python:      client.beta.memory_stores.create(...)
TypeScript:  client.beta.memoryStores.create({...})
Go:          client.Beta.MemoryStores.New(ctx, ...)
```